Getting per-operation setup hours and cycle times out of a customer's drawing takes three stages in Anthropic's Claude for Manufacturing plugin. First the part is built in Autodesk Fusion using the dimensions, tolerances and notes on the drawing. Next the user is asked to approve the model, the tolerance reading and the list of operations. Finally the times are derived, using the CAM toolpath if cutting data exists on file and the features if it does not. A plant without Fusion still gets a result, "a rung down the ladder" and labeled that way. This work belongs to the plugin's quoting chain.